**Downtime risk in the `v1beta1` move**

The move to Agent Sandbox `v1beta1` has a window of risk for self-hosted Claude Managed Agents on GKE. Sandboxes, the pods where a worker runs an agent's shell and file tools, can stop working from the cluster upgrade until the move ends. Rehearse the procedure on a staging cluster, and then carry out the real move while few sessions are running.